**Self-test: tuning Claude Opus 4.8 on the Claude API**

The questions use two terms. Effort is the parameter that trades intelligence against token spend. Adaptive thinking is enabled with `thinking: {type: "adaptive"}`.

**1. An agent runs at `max` effort. What should its max output token budget be?**
It should be large, starting at 64k tokens and tuned from there. The same holds at `xhigh`. Claude Opus 4.8 needs the room to think and act across subagents and tool calls.

**2. Adaptive thinking fires more often than wanted. What can cause this, and what helps?**
Large or complex system prompts can. Triggering is steerable, so add guidance and measure its effect on performance:

```text
Thinking adds latency and should only be used when it will meaningfully improve answer quality — typically for problems that require multistep reasoning. When in doubt, respond directly.
```

**3. Reasoning on a complex problem is shallow at `low`. Should the prompt or the effort change?**
Raise effort to `high` or `xhigh` rather than prompting around it, since moderately complex tasks at `low` carry some risk of under-thinking. If latency requires `low`, add a targeted line:

```text
This task involves multistep reasoning. Think carefully through the problem before responding.
```

**4. Which effort levels bring substantially more tool usage in agentic search and coding?**
Claude Opus 4.8 shows it at `high` and `xhigh`. Raising effort is a useful lever for tool usage, especially in knowledge work.

**5. The model is not using your web search tools. What belongs in the prompt?**
Describe clearly why it should use them and how.